Claude Desktop's built-in SSH client is an alternative to the `ssh` program for SSH sessions, which run Claude Code on a remote machine. Desktop can use it on Windows when you sign in with a Claude account, for example when Desktop was installed from the Microsoft Store. For setups such as `ProxyJump`, Kerberos, and SSH certificates (`CertificateFile`) in that situation, connect through Microsoft's OpenSSH client.